Computer use is a capability that lets Claude interact directly with a user's screen to open apps, navigate the browser or run tools. It is in research preview for both Claude Cowork and Claude Code. According to Anthropic, when Claude interacts with the screen it is designed to ask permission before accessing each application. The user can see what Claude is doing and can stop it at any step.